The Remember plugin for Claude Code handles session memory in three automatic steps. It captures each session, compresses it through Claude Haiku into tiered daily logs, and reloads context when the user starts a new session. According to the plugin's marketplace listing, the result is that Claude remembers the files that were changed, the decisions that were made and where work left off, without any manual effort from the user.